**Q: I pointed the claude-quickstarts Browser Automation Demo at a big, busy website and the browser actions keep failing. That has to mean my install is broken, right?**

Not necessarily, because the cause may be the site itself. The troubleshooting notes in the README for Anthropic's Browser Automation Demo (`browser-use-demo`) point out that some websites may have anti-automation measures. For failing browser actions, the README recommends trying simpler websites first to test functionality. It also recommends checking the browser view to see what's happening. The demo runs Playwright and Chromium in a Docker container, and a VNC/NoVNC server provides visual access, so you can watch the page while Claude's actions run.